**Q: How are differences scored in the run1-toml diff report?**

Each difference received one of four verdicts. The report, kept in Anthropic's code-migration-kit-with-claude-code repository, compared Translation A (built from the migration rulebook) with Translation B (a scratch baseline) of toml 0.10.2's `encoder.py`, and used this key:

- **rulebook right**: A's rulebook-derived answer wins.
- **native right**: B's independent answer wins.
- **both defensible**.
- **both wrong**.

Alongside each verdict, the report named the rulebook section that applied or the gap where the rulebook was silent. Gaps it found were turned into numbered amendments. For example, the missing rule on float formatting became Amendment 3, and the missing mapping for type-keyed dictionaries became Amendment 5.